`{"type": "adaptive"}` is the thinking configuration that Claude Fable 5.2 runs with when a Claude Messages API request contains no `thinking` key. The point matters in preserved-thinking tests, which check whether replayed reasoning stays valid: adding this configuration to a captured Claude Fable 5.2 request that had none only spells out what the request was already using.

```json
"thinking": {"type": "adaptive"}
```